Rolling back is possible when skill registration keeps failing in the Claude Plugins API: point `served_version_id` at an earlier working version and its skills are registered again, at the price of an irreversible pin. Whether to keep trying before that depends on the response to the repeated upload that again gave `registration_pending`. A temporary failure allows another upload after the `retry-after` wait, within a self-set cap, as every attempt adds a version. The other outcome goes to support along with the `request_id`. The header that separates them is `x-should-retry`: `true` for temporary, `false` for stop.